Signing in, refreshing tokens, installing and updating, and using connectors each depend on network access when Claude Code runs under the HIPAA configuration on a Claude Enterprise plan. Connectors from claude.ai rely on `mcp-proxy.anthropic.com`. The native installer, along with its updates, relies on `downloads.claude.ai`. Sign-in and token refresh rely on three hosts: `claude.ai`, `claude.com`, and `platform.claude.com`. That set doesn't cover everything, since plugin installs, npm and Homebrew update checks, and Claude Desktop's Code tab and Cowork call for additional hosts.